**Telling Claude which pixel space its zoom coordinates use**

For a crop request to land on the intended region, Claude has to know how large the image is and where coordinates start. The Claude Cookbook zoom-tool pattern, written in Python, supplies both in the user message. The question text declares that coordinates are absolute pixels measured from an origin at the top-left corner. The dimensions travel in a short text block placed ahead of every image, built from the size of the pre-resized copy that Claude is shown. For the notebook's first chart, that label reads `Image 0 (1325x777 pixels):`.